**Tracking who stopped being inspected**

A developer at a retail chain is building a dashboard of security setting changes. The chain's Claude Enterprise organization runs Inference hooks, which pass prompts to an AI security server for allow or deny verdicts, and administrators have been noting exemption changes by hand in a spreadsheet that is often out of date.

The organization's Activity Feed already records them. Edits to the Inference hooks exclusion list, the roles skipped by inspection, appear as role permission changes under two activity names:

```
rbac_role_permission_added
rbac_role_permission_removed
```

Neither name mentions Inference hooks, so a dashboard filter that looks only for the feature's name in the activity name would miss these events.

The feed covers the other scoping controls too. Changes to the **Inspect** setting, and to the roles inspected under **Only selected roles**, are recorded there as well.